# Lab exercise: submit the work before the worker exists

In Claude Managed Agents (beta), a `self_hosted` environment is a work queue served by an environment worker, a process on your own infrastructure that runs the agent's tool calls. This exercise reverses the usual order to show the queue at work. It uses the Claude API, the Python SDK and the `ant` CLI worker.

**1. Leave the worker stopped.** On your own machine, with `ANTHROPIC_API_KEY` set to your Claude API key, open a session on the environment and hand it a task as a `user.message` event:

```python
client = anthropic.Anthropic()

session = client.beta.sessions.create(
    agent=agent_id,
    environment_id=environment_id,
)

client.beta.sessions.events.send(
    session.id,
    events=[
        {
            "type": "user.message",
            "content": [
                {
                    "type": "text",
                    "text": 'Write the output of "uname -a" to hello.txt in your working directory.',
                },
            ],
        },
    ],
)
```

**2. Observe the wait.** The missing worker doesn't make the session fail. It sits in the environment's queue until some worker claims it.

**3. Bring the worker up.** On the worker host, export `ANTHROPIC_ENVIRONMENT_KEY` and `ANTHROPIC_ENVIRONMENT_ID`, create the working directory, and start polling. On Linux that is `ant beta:worker poll --workdir /workspace`. On macOS, whose root volume is read-only, use `ant beta:worker poll --workdir ~/workspace`.

**4. Read the evidence.** After the worker has claimed the session and the agent has written the file, print it on the worker host:

```bash
cat /workspace/hello.txt     # Linux
cat ~/workspace/hello.txt    # macOS
```

**Question.** Why does this output prove where the tools ran?

**Answer.** `uname -a` describes the kernel of the machine that executes it. The file shows your host's kernel, so the tool calls were executed on your host, while Claude itself ran on Anthropic's side.